# Decision guide: keep waiting, act or stop in Claude Managed Agents on Amazon Bedrock

A client reading the beta stream `GET /anthropic/v1/sessions/{session_id}/events/stream` must decide what each status event asks of it.

**Keep waiting**
- Thread running: the thread has begun executing.
- Thread rescheduled: a transient error occurred, and the thread is retrying automatically.
- `BetaManagedAgentsBedrockSessionUpdatedEvent`: an update changed one or more session fields. Expect the new configuration from the next turn.

**Act**
- Thread idle (`session.thread_status_idle`): the thread has yielded and awaits input.
- `agent.mcp_elicitation`: an MCP server needs a person to do something, such as sign in. Nothing answers by default and no time limit applies. An answer is possible only while the session accepts events, which excludes terminated and archived sessions.

**Stop**
- Thread terminated: send this thread no more input, because it accepts none.
- `session.deleted`: the session is gone, active streams are terminated, and no further events will come. Its fields are `type`, `id` and a date-time `processed_at`.

The four thread status events appear on the thread's own stream, and those of child threads are also cross-posted to the primary stream.

**Do not build on outcome events**
The stream's event types include `span.outcome_evaluation_start`, a heartbeat (`BetaManagedAgentsSpanOutcomeEvaluationOngoingEvent`) that separates an active evaluation from a stuck one, and `span.outcome_evaluation_end` with its verdict and aggregate token usage. After `needs_revision` another cycle follows, while `satisfied`, `max_iterations_reached`, `failed` and `interrupted` end evaluation. Outcomes are unsupported on Amazon Bedrock, however. Sending `user.define_outcome` returns a 400 error, and when the error has details, `error.details.error_code` is `feature_unsupported_on_platform`.